"Claude asked to create the file, but nothing showed up on disk." Daniel, a student building a note-taking app on the Claude API, added Claude's built-in file tool to his request and expected new notes to appear in his folder.

Nothing is broken. The text editor tool does not touch files on its own. What is built into Claude is the schema, so Claude knows how to ask for a file operation, but it only asks. Performing the operation is the application's job. Daniel's app needs functions that receive each request and act on it: one that creates a file, one that reads a directory, one that replaces text, and so on for the operations Claude may request. Once that code exists and runs when Claude asks, the note gets written to his folder.